Midway through a repository-wide bug sweep, Farrah realizes she aimed it at the wrong folder and halts it. The job still appears at the bottom of her screen, and she wonders whether the stop registered.

The sweep is a Claude Code dynamic workflow, a script that runs many subagents in the background. She has two places to manage a run after it starts: the `/workflows` view, and the run's progress line in the task panel below the input box, which she can expand.

A stopped run remains in the task panel for as long as any of its agents' processes are still running, which explains what she sees. If the entry lingers, she can stop the run a second time. Claude Code then re-signals those remaining processes.